**`match block.name`: tool dispatch in a subagent**

`match block.name` routes each `tool_use` block (a tool call in a Claude API response) in the subagent loop of Anthropic's Python orchestration mode example. Every call yields a `tool_result` dict with `type`, `tool_use_id` (set to `block.id`), `content` and `is_error`. If no report was filed, all results go back in one user message.

```python
match block.name:
    case "report_findings":
        report = json.dumps(block.input, indent=2)
        output, is_error = "Findings recorded.", False
    case "bash":
        output, is_error = handle_bash_block(block)
    case _:
        output, is_error = f"unknown tool: {block.name}", True
```